A book-club helper looks up titles in a library catalog through a tool. Whenever it resumes from its saved conversation, the Claude API refuses the request. The saved list holds Claude's replies, including one asking for a lookup, but nothing that answers it.

The helper runs the streaming tool runner from the Python SDK (`client.beta.messages.tool_runner(...)` with `stream=True`, in the beta namespace). A turn that continues has a second half, the user turn carrying the matching `tool_result`, and the API rejects a history that lacks it. `runner.generate_tool_call_response()` supplies that turn. A paused turn (`pause_turn`) has none, so the value is appended only when it is not `None`.

```python
if message.stop_reason in ("tool_use", "pause_turn"):
    response = runner.generate_tool_call_response()
    if response is not None:
        history.append(response)
```

This step follows appending the assistant message, and it is skipped for any other `stop_reason` because the call executes the tools.